Three scopes can authorize reading the block that keeps an organization's members from asking for a directory connector: `read:connectors` or `read:org_audit` on an Admin API key, and `read:compliance_org_data` on a Compliance Access Key. The last one works only while the Compliance API is enabled. These are the credentials for `GET /v1/organizations/connector_request_blocks/{directory_connector_id}`, known as Get Connector Request Block in the Claude API's Connectors API. That API is a beta for Claude Enterprise organizations only, with Claude Platform (Claude Console) and HIPAA-readiness organizations excluded.